**Signing in and pointing `ant` at Anthropic-managed Google Cloud**

Reaching Claude Models on Google Cloud (Anthropic managed) from the `ant` CLI (1.43.0 or later) takes a Google sign-in and two identifiers. `ant auth login` plays no part; the sign-in command belongs to `gcloud`:

```bash
gcloud auth application-default login
```

The identifiers are the project and the workspace. They can be exported as `ANTHROPIC_GOOGLE_CLOUD_PROJECT` and `ANTHROPIC_GOOGLE_CLOUD_WORKSPACE_ID`, or passed on the command line as `--google-cloud-project` and `--google-cloud-workspace-id`.